Tomasz maintains two services that let Claude edit configuration files. The newer one runs a Claude 4 model, the older one runs a Claude model from before Claude 4, and he was about to put a single shared setting for file editing into both.

The feature in question is Claude's Text Editor Tool, the built-in tool for viewing, editing and creating files, and its version has to match the model in use. Claude 4 and later models take `text_editor_20250728`. Earlier Claude models take `text_editor_20250124`. In Python, each service sets its own value:

```python
# For Claude 4 and later models
text_editor = "text_editor_20250728"

# For earlier Claude models
text_editor = "text_editor_20250124"
```

The handlers differ too. The newer version uses the tool name `str_replace_based_edit_tool`, while the older one uses `str_replace_editor` and also has an `undo_edit` command.